**Q: My driver for the Anthropic Python SDK's browser toolset keeps failing on `new_tab`. And does the `active` flag really matter? I figured `confirm` looks at the live browser anyway.**

It doesn't. `confirm`, your approval callback, is shown the tab URL from your driver's last `_browser_state` report, not from the browser itself. For that reason, a `browser_toolset_20260801` driver must mark exactly one tab `active`, do so truthfully, and honor `tab_id` in every member tool that takes one. A wrong report means the approver sees the wrong page.

For the failure, check which tabs you report as active. After `new_tab`, the new tab must be the only active one, or the call fails. Leaving the previous tab marked `active` breaks that rule.